Persistence across sessions is an optional extension of the Slack × Claude Managed Agents bridge in anthropics/claude-quickstarts. The `sessions.create` call is given `resources: [{type: "memory_store", ...}]` along with an ID looked up in `claude-lock.json`, the file where `ant apply` records the resources it creates. That ID exists once a `memory_stores/<name>.yaml` file has been added and applied. The resource that provides this persistence is the memory store.